**Making a case split disappear**

A proof without a case split is both shorter and more general, and one can sometimes be found exactly when a single case refuses to close. The place to look is the hypothesis of the stubborn case, which frequently forces something strong about an intermediate object nobody has inspected. Using that consequence directly can replace the original chain of argument. Looking for such a route first, rather than pushing through the hard case, is the advice of step 5b in Anthropic's math-olympiad skill.